**Q: I assume veloVI follows a register-the-data, build-the-model, then train pattern. Is that how the bio-research plugin's scvi-tools skill does it?**

That's the order it uses. In the veloVI reference of the scvi-tools skill (Anthropic's knowledge-work-plugins repository), `setup_anndata` registers the AnnData object `adata` and names its spliced and unspliced layers. The model is then created with `scvi.model.VELOVI(adata)` and trained with `max_epochs=500`, early stopping turned on and a batch size of 256.

```python
import scvi

scvi.model.VELOVI.setup_anndata(
    adata,
    spliced_layer="spliced",
    unspliced_layer="unspliced"
)

vae = scvi.model.VELOVI(adata)

vae.train(
    max_epochs=500,
    early_stopping=True,
    batch_size=256
)

vae.history["elbo_train"].plot()
```

The last line is the training check: it plots the `elbo_train` entry of the model's history.